**Two people a sign-out request can never target**

An organization's primary owner cannot be signed out of Claude by any API key or token, and a key or token cannot sign out the person it acts for. Either attempt against the Claude API's Sign Out User endpoint, `POST /v1/organizations/users/{user_id}/sign_out`, ends in a `400`. In this beta for Claude Enterprise organizations, the first case carries the error code `cannot_sign_out_primary_owner` and the second carries `cannot_sign_out_self`.